**`AbortError` in the TypeScript Agent SDK**

`AbortError` is the custom error class that the TypeScript Agent SDK (`@anthropic-ai/claude-agent-sdk`) uses for abort operations. It extends the built-in `Error`:

```typescript
class AbortError extends Error {}
```

No other error class appears in the SDK's typed API. When the Claude Code process exits or fails to launch, the message iteration rejects with an error that has no SDK class to match on. The Agent SDK troubleshooting guide organizes those failures by their error message and gives the cause and fix for each.